# Decision Guide: Which Zoom Apps SDK Event Tracks a Change Around the App?

This guide matches a need to a Zoom Apps SDK event. It draws on the events reference in the zoom-apps-sdk skill of the partner-built Zoom plugin, a Claude plugin kept in the anthropics/knowledge-work-plugins repository.

**The app needs to know whether it is being shared.** Listen for `onShareApp`, which signals a change in app sharing status and supplies `isShared`.

**The app may move to its own window.** Choose `onAppPopout`. It fires both when the app pops out to a separate window and when it returns, and it supplies `isPopout`.

**A meeting could start while the app is in the main client.** That is a change of running context, reported by `onRunningContextChange` through the `runningContext` field.

**The user may switch breakout rooms.** Subscribe to `onBreakoutRoomChange`, and have the handler fetch the meeting UUID and state again for the new room.

**Another instance of the app is involved.** Two communication events apply. `onConnect` announces that another app instance has connected. `onMessage` delivers a message from a connected instance, and the handler parses its payload as JSON:

```javascript
zoomSdk.addEventListener('onMessage', (event) => {
  const data = JSON.parse(event.payload);
});
```

**The app uses Collaborate mode.** Changes in the state of that mode arrive through `onCollaborateChange`.

**The app renders in an immersive or camera context.** Wait for `onRenderedAppOpened`, which the reference files under Layers events and which fires once that rendering context has opened.